**I figured every cloud that hosts Claude has the same tool runner coverage, Managed Agents included. Right?**

Not quite. Coverage of the tool runner, the SDK helper that runs your tools and manages the request/response cycle, depends on the platform. It is supported in beta with the Messages API, for all models, on these five:

- Amazon Bedrock
- Amazon Bedrock (bedrock-runtime)
- Claude Models on Google Cloud (Anthropic managed)
- Claude Models on Google Cloud (Google managed)
- Microsoft Foundry

Managed Agents support for the tool runner is listed only for the Claude API and Claude Platform on AWS, where it is also in beta. Watch the AWS names in particular: Claude Platform on AWS is listed with both APIs, whereas the two Amazon Bedrock entries are listed with the Messages API only.